**Q: I assumed response time depends only on which model I pick. Does anything else affect how long I wait for Claude's output?**

Several things can. The wait you describe is latency, the delay between submitting a prompt and receiving the generated output; lower latency means faster responses. Model size is one factor that can affect it, and so are hardware capabilities, network conditions, and the complexity of both the prompt and the generated response. That means what you ask, and what you ask the model to produce, can play a part too. Fast response times are crucial for real-time applications, chatbots and interactive experiences, so latency deserves attention if your Claude API application falls into one of those groups.